**Which pattern to start with for a Zoom Virtual Agent web integration**

A developer adding Zoom Virtual Agent to a website has a default choice and a backup. The default is to go campaign-first, and an entry ID is held in reserve as a fallback. This ordering comes from the partner-built Zoom plugin for Claude in anthropics/knowledge-work-plugins on GitHub, whose web example titled "Campaign and Entry Patterns" marks the Campaign-First Pattern as the recommended one.